A two-person shop selling a résumé review service is writing its dependency policy. One partner proposes skipping tests whenever an upgrade of the Anthropic Go SDK leaves the first number of the version unchanged, on the theory that such upgrades never break anything.

For most upgrades the theory holds up. The Go SDK generally observes the conventions of SemVer 2.0.0, the scheme that signals compatibility through major, minor and patch numbers, and backward compatibility is treated seriously so that upgrades go smoothly. "Never" is too strong, however. A backward-incompatible change may ship as a minor version when it isn't expected to affect the vast majority of users in practice. The same applies to internals that are technically public but not intended or documented for external use. A service with unusual usage could be among the few affected, so the policy should keep the test run for minor upgrades too.